Omar inherited a Google Cloud credentials file from another team and set `inferenceVertexCredentialsFile` to its path, but Claude Desktop on 3P won't accept it for Google Cloud's Agent Platform (formerly Vertex AI). The key takes any Application Default Credentials JSON format, so he suspects a value inside the file.

Three fields are worth inspecting, because Claude Desktop on 3P may refuse a credentials file on account of them:

- `token_url`, if it is outside Google's own services
- `service_account_impersonation_url`, if it is outside Google's own services
- `universe_domain`, if it isn't `googleapis.com`

Omar opens the JSON and compares each field that appears with these conditions. If the file is an `external_account` configuration, he also confirms that its `credential_source` is of type `file` or `url`, as `executable` sources are not supported.